**A colleague told me the HubSpot integration for Claude ignores social media completely. True?**

Your colleague is mistaken. The HubSpot integration in the Claude marketplace lists four social media tools: `get_social_channels`, `read_social_posts`, `manage_social_posts` and `get_social_post_analytics`. By their names, they deal with social channels, reading posts, managing posts and post analytics. The confusion may come from the listing's description of campaign analysis, which mentions emails, landing pages and blog posts without naming social posts, but the social tools are present in the tool list itself.